**I'm new here and have a Claude Console account that I use for API work. Can I call the endpoint that validates a plugin marketplace on GitHub?**

Not from that organization. Validate Plugin Marketplace Repository (`POST /v1/organizations/plugin_marketplaces/validate_repository`) belongs to the Plugins API, and the Plugins API is available to Claude Enterprise organizations only. Claude Platform organizations, the ones managed in Claude Console, don't have it. One further exclusion applies: the Plugins API is not available to organizations with HIPAA readiness enabled. To check whether a public GitHub marketplace would synchronize into claude.ai through this endpoint, you need a Claude Enterprise organization that doesn't have HIPAA readiness enabled.